**Remote control machines in chats moved from the Claude Science app**

A machine connected with remote control, Claude Science's HTTPS connection method, can be used in a chat you moved from the standalone Claude Science app. Ask Claude for the machine by name and select **Allow**. In most moved chats, that machine then replaces your own computer, and you can't switch back. If you want both, or the machine doesn't connect, start a new chat in the same project.